A natural-history collection has drawers full of transcribed specimen labels that need tidying with the Claude API. The Java developer on the project has written a loop that sends one label per call and keeps a spreadsheet recording which groups have been submitted.

Claude Platform offers batch processing for messages, and the Anthropic Java SDK supports it. The entry point hangs off the messages service of an ordinary client:

```java
AnthropicClient client = AnthropicOkHttpClient.fromEnv();

client.messages().batches()
```

The second line is the namespace under which the message batch methods are found; a batch operation is called on what `batches()` returns. Note that the path begins with `client.messages()`. Batches can also be listed, and the list can be paginated through, so the collection's developer can ask the API which batches exist.